A saved Claude Console key and an Anthropic profile can both still reach the Anthropic API from Claude Code on a computer whose managed settings name your organization, unless the organization sign-in is required as well. In that situation the saved Console key also works at an `ANTHROPIC_BASE_URL` that the developer sets. The organization of these two credentials goes unchecked by `forceLoginOrgUUID`, whose check happens locally on the developer's machine and shouldn't be treated as a security boundary for Enterprise Admin Console settings.